Manual chain of thought (CoT) prompting is the practice of requesting step-by-step reasoning in the prompt before the model gives its answer. Anthropic's article "Best practices for prompt engineering for 2026", dated November 10, 2025, lists four situations for using it. The first is when extended thinking, Claude's feature for automating structured reasoning, isn't available, with the free Claude.ai plan given as the example. The others are when you need transparent reasoning that you can review, when the task requires multiple analytical steps, and when you want to ensure the AI considers specific factors.